# Five Wrong Assumptions About Workflow Run Events

In Claude Managed Agents (beta), an agent can write a workflow, a program that runs many agents, and start a workflow run that executes it. Each belief below produces a bug in a client that follows runs.

**"A webhook will tell me when the run finishes."** Run events don't trigger webhooks. They arrive on the session's event stream, which is the primary thread's stream. You also get them by listing the session's events.

**"`workflow_run.error` means the run is over."** That event reports either an error of a run or a start that the server refused. When its `workflow_run_id` is `null`, no run started. In every other case, log the `type` and the `message` from `error` (the message is safe to log) and follow the run until `workflow_run.status_ended`. A run that ends in `error` sends both events with the same error, `workflow_run.error` first.

**"`completed` means success."** The result `{"type": "completed"}` says that the workflow finished running. Work on a thread may have failed, or a thread may never have been created. Read the events of each of the run's threads to find out.

**"`stopped` means my agent chose to stop."** The result `{"type": "stopped"}` covers a stop by the agent and also an archived session, without saying which one applied. Don't treat those two as the only causes.

**"Phases always follow the declared list."** Phases, the named stages of a run, execute one at a time, in the order of `phases`, and at most once each, but the API makes no guarantee of this. Expect overlapping open phases, a phase absent from the list, and a listed phase that never starts, even when the run completes. You can rely on one rule: a phase that starts also ends, ahead of `workflow_run.status_ended`.